`anthropic_beta_claude_tag_slack_channel`, from the Anthropic Terraform provider, takes over a Slack channel that is already set up for Claude Tag. On the first apply it clears any stored `enabled`, `instructions`, `model`, `environment_id` and `guest_policy` that the `settings` argument leaves out. The plan does not list these removals. Once cleared, a setting is inherited, and its old value cannot be restored.